The manager of a university genomics core gets mixed requests in a single week: one group needs samples from different runs merged, another measured RNA and protein together, and a third has spatial data to break down by cell type. He wonders whether one tool covers them all. The scvi-tools skill of Anthropic's Bio-Research plugin does, and it pairs each job with a model. It is meant for data integration and batch correction (scVI/scANVI), ATAC-seq chromatin accessibility analysis (PeakVI), CITE-seq RNA-plus-protein analysis (totalVI), multiome RNA+ATAC analysis (MultiVI), spatial transcriptomics deconvolution (DestVI), label transfer and reference mapping (scANVI/scArches), and RNA velocity (veloVI). It also covers any other deep learning-based single-cell method, including learning latent representations of single-cell data. For his week, that means scVI or scANVI for the merge, totalVI for RNA with protein, and DestVI for the spatial request.